Before moving a brewery's inventory agent onto its own hardware, the lead developer drafts a who-handles-what table and marks most security rows "vendor." The plan uses self-hosted sandboxes on Claude Managed Agents (beta), where the brewery's worker process serves sessions. Five rows must move to the brewery's column, because Anthropic cannot:

1. Know that the environment service key, `ANTHROPIC_ENVIRONMENT_KEY`, leaked. Revoke and replace it immediately on suspicion.
2. Verify the worker build. It does not inspect the image or runtime.
3. Isolate tools from each other inside the sandbox, where its security boundary stops.
4. Enforce a permission policy against code on the worker's host, including the agent's `bash` commands. Serve `always_ask` or `auto` custom tools from a process the sandbox can't reach.
5. Enforce data retention once session content reaches the worker.

Anthropic still secures session and work queue integrity, multitenant isolation and agent-context minimization.